**Q: Code search on `find_standard_statement` came back empty. Now what?**

An empty result from that Learning Commons Knowledge Graph tool probably means the code's format doesn't match the format the graph uses. The `k12-lesson-plan-creation` skill in anthropics/k12-teacher-skills instructs Claude to fall back to a keyword search in that case:

```
find_standard_statement(keywords=["<word or phrase>", "<word or phrase>", …], academicSubject="<subject>")
```

Keyword results come back with real `code` values, and those values reveal how the graph formats its codes. With the correct format in view, the code search can be retried. The skill caps the lookup at 3 calls to `find_standard_statement` in total.